The 1Password Developer Tools plugin for Claude includes two components. The first is named `1password`, and it runs on the user's computer. The second is named `1password-environments`, and it manages secrets in 1Password Developer Environments. Both appear under "What's included" on the plugin's Claude marketplace listing, which describes the plugin as a way to keep secrets, API keys and tokens out of committed .env files.